Mechanics using a car-diagnosis assistant on Claude Sonnet 5.5 usually answer quickly, but roughly one turn in ten follows a long spell under the hood. Those sessions cost noticeably more.

The cause is the duration of the prompt cache, the Claude API feature that bills a repeated prompt prefix at a cheaper read price. A 5-minute entry expires during a long pause, and the prefix is written again. The 1-hour duration suits this garage.

When Anthropic paused 10% of turns in its triage benchmark on Claude Sonnet 5.5 (September 24, 2026), the 5-minute setting averaged 54% more than the 1-hour setting, ranging from 36% to 73% more. At 5% paused the gap was 5% on average, within run-to-run variation because those pauses fell on small prefixes. Count the gaps between requests: the measured break-even on this model is about 3.1% of turns.